**My understanding is that Anthropic tells retailers to start with a pilot and deal with governance later. Have I got the order right?**

The order is the reverse. In "The enterprise AI transformation guide for retail," Anthropic sets out a structured approach with three steps, and governance belongs to the first. Step one is to lay the foundation with stakeholder alignment and governance. Pilots come second: Anthropic advises launching strategic pilots designed for quick, impactful wins. The third step is to scale what works while building organizational capability.